Only the original host of a Zoom Video SDK for Web session can take the host role back, and the call for doing so is `reclaimHost()`. Other changes target a user by ID: handing over the host role uses `makeHost`, granting and removing the manager role use `makeManager` and `revokeManager`, and ejecting someone from the session uses `removeUser`. A display name is changed with `changeName`, where the user ID is optional. Each call returns an `ExecutedResult`, and the Zoom plugin's reference lists them as the host controls of `VideoClient`.

```typescript
client.makeHost(userId);
client.changeName(name, userId);
client.reclaimHost();
```